Before putting an agent on a coordinator's roster in Claude Managed Agents (beta), or naming it among the agents that another agent's workflow runs can use through `workflows.predefined_agents`, check that it has no multiagent settings of its own. Both placements are closed to any agent whose `multiagent` field is set. Which of the two block types it uses makes no difference, so an agent meant to serve as someone else's worker needs `multiagent` left unset.